**Charts, state and scripts in a Claude financial analysis quickstart**

Data visualization with the Recharts library, state held in React hooks, type-annotated function components, and strict TypeScript with proper type definitions make up the style that the claude-quickstarts CLAUDE.md sets for one of its projects. That project is the Financial Data Analyst. Developers install its dependencies, start its dev server, lint it and build it with the following scripts, in that order:

```bash
npm install
npm run dev
npm run lint
npm run build
```